# Review notes: two Claude Code prompts from a teammate

A teammate shared two prompts written for the Claude Code coding agent and asked for comments.

## Prompt 1

```
> refactor the auth module to use the new session store instead of SessionCache
```

**Comment:** The wording is fine, but check the mode before sending it. This change spans multiple files, and we want to review its full scope before any edit happens. That is the case for plan mode, which you enter by pressing Shift+Tab until the mode indicator shows "plan." Claude Code then analyzes the code and writes a numbered plan listing each file it will modify and what changes there. No file is edited until you approve. If the plan reaches too far, amend it with an instruction such as "don't touch the logout route." Otherwise approve it as-is.

## Prompt 2

```
> add tests for the invoice code
```

**Comment:** This names neither the source file nor the tests to imitate. When code lacks coverage or needs edge-case tests in our conventions, give Claude Code the file, the cases, and an existing test directory:

```
> add tests for @src/billing/invoice.ts — cover the edge cases around partial refunds. match the style of the existing tests in tests/billing/
```

With this version, Claude Code reads the source file together with the reference directory, generates a new test file in the same style, and runs it to confirm that the tests pass. Expect a question at the end if obvious coverage gaps remain, because Claude Code flags them and asks whether to address them.